**Why `True` becomes `true` when preparing tool sample data**

Python capitalizes the boolean `True`, while JSON writes it in lowercase as `true`. A developer preparing sample argument data for a Claude tool schema on Amazon Bedrock meets this difference when a Python dictionary has to become proper JSON for a schema converter. An entry written in Python as `"active": True` ends up like this:

```json
{"profile": {"active": true}}
```

Changing that capital letter is the main edit in the step known as converting the dictionary to JSON.